**On our no-code platform, customers create their own Claude-powered agents by writing instructions for them. How is that classified?**

An agent or app builder is a promptable offering on Claude Platform. Offerings are sorted into promptable and non-promptable by what end customers, here the people building on your platform, are able to do. In a typical builder they write the instructions for agents of their own, and what they get back is whatever those agents produce. One customer might set up an agent that drafts sales emails while another sets one up to plan events, and in each case the customer wrote the instructions.